**Q: Say the policy only mentions "service providers" generically and a new vendor gets signed. My guess is that policy-monitor in privacy-legal calls that advisable rather than required. Correct?**

Yes, that matches the hypothetical example in the policy-monitor skill of the privacy-legal plugin (anthropics/claude-for-legal). In it, the policy says "we may share data with service providers," and a DPA (data processing agreement) was signed with a new analytics vendor. The policy doesn't name the vendor, but it doesn't exclude the vendor either. The skill classifies this as an ADVISABLE update, its label for cases where the policy is silent but not in conflict. The suggestion is conditional: add the vendor to a named subprocessor list if one is maintained.